A freelance designer has chosen a Solarpunk look for a community garden's app. She worries that the result will be a timid wash of gray with one green button, and she wants her prompt to Claude to say how the style should be carried through.

The `<use_interesting_themes>` block of `FRONTEND_AESTHETICS_GUIDE.md`, from Anthropic's archived repository `anthropics/riv2025-long-horizon-coding-agent-demo`, closes with three lines on this:

```
Implementation approach:
- Select a primary theme to define the core color palette
- Apply theme through backgrounds, borders, shadows, and gradients
- Commit to bold choices rather than safe, muted palettes
```

One theme leads and sets the core colors, which in her case is Solarpunk. The theme is then expressed in four places: backgrounds, borders, shadows and gradients. The last line speaks to her worry directly, since it asks for bold choices over safe, muted palettes.